**Finding mismatches between code and components**

When code and the components in a Sketch design do not match, a user can have Claude compare them and fix the inconsistencies. The Sketch listing on the Claude marketplace places this task under the heading phrase "Explore designs and Libraries". By the listing's account, the tool that makes it possible is Sketch's MCP server, which runs locally on the user's device with any open document.